**Q: What can I sort connector usage by? I tried ranking by write calls since January 2026 and got a 400.**

The date range caused that error. On the Claude API's `GET /v1/organizations/analytics/connectors` endpoint, sorting by `read_call_count`, `write_call_count` or `unclassified_call_count` returns 400 when the requested dates include a day before 2026-05-29. Start the range on or after that day:

```
GET /v1/organizations/analytics/connectors?starting_date=2026-05-29&order_by=write_call_count
```

The `order_by` parameter accepts five values: `connector_name` (the default), `distinct_user_count`, `read_call_count`, `unclassified_call_count` and `write_call_count`. Any unsupported value also returns 400. The date restriction names only the three call-count fields. Using the endpoint takes a Claude Enterprise plan and an API key with the `read:analytics` scope.